**Stopping Claude account plugins from arriving in Claude Code**

Plugins flow in a single direction between a Claude account and Claude Code. The account is read, and nothing in it is ever altered by the sync. A developer who does not want account plugins brought into Claude Code at all can turn the flow off in Claude Code settings by giving `syncClaudeAiPlugins` the value `false`.